# How to detect plugin changes with the Claude Enterprise Plugins API

These steps apply to Claude Enterprise organizations and use an Enterprise Admin API key with the `read:plugins` scope. The *served* version is the version of a plugin that members receive.

1. **Fetch the full list on every run.** The Python SDK pages automatically:

   ```python
   client = anthropic.Anthropic()

   plugins = client.organization.plugins.list(owner_type="organization", limit=20)

   for plugin in plugins:
       print(f"{plugin.id}: {plugin.name}")
   ```

   This filter returns organization-owned plugins only.

2. **Use `updated_at` for what it covers.** The timestamp advances when a different version is served, when the plugin becomes pinned, and normally when a new version is stored.

3. **Compare other fields for what it misses.** A waiting version moves `updated_at` once it is served, but not necessarily when stored, so compare `latest_version_id` with the previous run. Installation settings, shares, and scan-only changes do not move it.

4. **Record `content_scan` each time.** It is `null` for a version never scanned, and otherwise contains `status`, `assessment`, and `reason`. `status` is `processing`, `completed`, or `errored`, the last meaning that no result can be reported. A rescan in progress may be invisible: among several scans of a version, the newest completed one is reported, even if a later one is `processing` or `errored`.

5. **Interpret lookup failures.** When you recheck a stored ID with `GET /v1/organizations/plugins/{plugin_id}`, a `404` means that the ID has the `plugin_` prefix but is not in your organization's inventory. A `400` results when the prefix is missing. A Git synchronization or an account deletion can remove a plugin without an event, and the full list shows that it is gone.